**I have P/E ratios, growth and margins for my peer group in Claude. How do I get from a pile of metrics to a ranking?**

That is the Analyze phase of Claude's competitive analysis workflow, where Claude processes retrieved data to show relative attractiveness. Once peer metrics have been pulled from S&P Global, a prompt like this covers it:

```
Rank these companies by revenue growth and margin expansion. Calculate the PEG ratio for each. Identify which companies are gaining market share based on relative growth rates. Flag any companies with declining margins.
```

You get a ranking, a PEG ratio for each company, a view of who is gaining share, and a flag on any peer whose margins are falling.